**Q: Building an MCP client over HTTP. Which errors mean my headers were too large?**

Watch for `413 Request Entity Too Large` and `431 Request Header Fields Too Large`. These are the standard HTTP status codes that servers and intermediaries use to reject oversized headers. Under SEP-2243 (created 2026-02-04, Final), the Model Context Protocol proposal that mirrors request fields into headers on the Streamable HTTP transport, clients SHOULD handle both responses gracefully. The SEP defines no header size limit of its own, and servers and intermediaries may set theirs independently, so the point of rejection varies by deployment. A header that mismatches the body is a different failure, answered with `400 Bad Request`. For authoritative rules, follow the current MCP specification.